An independent web developer is drawing up next year's budget and needs to decide how to pay for Claude Code. Some months he codes lightly; others he works in it all day.

Kashyap Coimbatore Murali's Claude Code ROI guide lists three subscription prices, as they stood in that guide:

- Claude Pro: a predictable $20/month
- Claude Max 5x: $100/month, for heavy development
- Claude Max 20x: $200/month, for intensive workflows

API users, the alternative group, pay per token instead of a monthly price. The guide notes that annual discounts may be available for subscription plans. The author also advises that for regular Claude Code usage, Max subscriptions are often more predictable than API costs, because individual developers can't control API optimizations like prompt caching.